`run_conversation` is a Python function, written by the developer, that drives tool use with Claude on Amazon Bedrock:

```python
def run_conversation(messages):
    while True:
        result = chat(messages, tools=[get_current_datetime_schema])

        add_assistant_message(messages, result["parts"])
        print(result["text"])

        if result["stop_reason"] != "tool_use":
            break

        tool_result_parts = run_tools(result["parts"])
        add_user_message(messages, tool_result_parts)

    return messages
```

It relies on the developer's own helpers: `chat` calls Claude and returns the parts, stop reason and text, `run_tools` executes requested tools, and the two `add_` functions append messages. `get_current_datetime_schema` describes a datetime tool. Once the loop breaks, the updated messages are returned.